**The Windsor.ai plugin for Claude: scope and data sources**

Windsor.ai is a plugin listed in the Claude marketplace at claude.com/marketplace/plugins/windsor-ai-connector. According to its listing, a user can ask Claude about data from 350+ sources in one chat and then make changes to campaigns, posts and listings.

The listing names six kinds of work the plugin is meant for: cross-channel reports, SEO (search engine optimization), social media, PPC (pay-per-click advertising), CRM (customer relationship management) and ecommerce. It covers a single ad account or several. Its own illustration is one question that compares Meta Ads and Google Ads spend with sessions from Google Analytics 4 (GA4) and revenue from Shopify or HubSpot.

The sources that the listing names can be sorted into two groups. The first covers advertising, analytics and social platforms. On Google's side these are Google Ads, Google Analytics 4, Google Search Console, Google Business Profile, Google Merchant Center and YouTube. From Meta come Instagram, Meta Ads (Facebook Ads) and Facebook Pages. The rest are TikTok, TikTok Ads, LinkedIn Ads, LinkedIn Pages, Microsoft Ads (Bing), Amazon Ads, Pinterest and Snapchat.

The second group holds ecommerce, CRM, finance and data-warehouse systems: Shopify, Amazon Seller Central, Klaviyo, HubSpot, Salesforce, GoHighLevel, Stripe, QuickBooks and BigQuery. The listing's roster ends with "and more", so these names are a selection from the 350+ and not the complete set.